A base price of $8 for input and $40 for output per million tokens, double the $4 / $20 of Claude Opus 5.6, identifies Claude Fable 5.2. Its knowledge is most extensive and reliable through June 2026. On the Claude API its effort defaults to `high`, and adaptive thinking stays on at all times. The model offers 1M tokens of context and up to 128K output tokens on synchronous Messages API calls.